Mei is building a dashboard for a game studio that shows how Claude is actually configured in each Slack channel and workspace, counting values handed down from higher levels. In the Claude Tag beta API she uses List Slack Channels and List Slack Workspaces:

```
GET /v1/organizations/claude_tag/slack_channels
GET /v1/organizations/claude_tag/slack_workspaces
```

With `include_inherited=true`, each item's `settings` holds what applies in that channel or workspace. She plans for two behaviors. First, if a settings level could not be read, the request fails with 503 rather than resolve against it, so her dashboard must handle that status. Second, a `page` cursor resumes only a request with the same `include_inherited` value. A cursor from a request made without the option cannot continue a request made with it, so she keeps the value fixed across pages.